**Q: Do I have to reattach the floor plan every morning for the Claude for Manufacturing production report?**

Not once the layout is saved. It then rides the plant setup page, and any new task finds it with no file attached by running:

```
plant_setup.py find
```

The `daily-production-report` skill has Claude say "saved", and name the page, only after the `saved` step confirms it. There is an exception to watch for. Without the artifact tools, or if the page is refused, the layout does not reach the plant setup page. In that case Claude says the layout is only in this task's `profile_path`, the location of the plant profile, and that it lasts only for this task.